**Worked example: questioning a stored hiking guide and trail map with Claude**

An outdoor club uploaded two files to the Claude Files API, a PDF guide and a PNG map. Each upload response contained an `id`, which the club's Python app stored as `guide_id` and `map_id`. That `id` is the value a Messages request expects in `file_id`.

To see information about one of the stored files, the developer calls:

```python
print(client.files.retrieve_metadata(guide_id))
```

The guide is `application/pdf`, one of the two types a `document` block takes, the other being `text/plain`. The request puts the instruction first and the file reference second:

```python
response = client.messages.create(
    model="claude-opus-5-6",
    max_tokens=1024,
    messages=[{
        "role": "user",
        "content": [
            {"type": "text", "text": "Summarize the easy routes in this guide."},
            {"type": "document", "source": {"type": "file", "file_id": guide_id}},
        ],
    }],
)
print(response)
```

Three optional fields can be added next to `source`: a `title`, a `context` string describing the document, and `"citations": {"enabled": true}` to switch citations on.

The map is a visual task, so it needs an `image` block. That block serves `image/jpeg`, `image/png`, `image/gif` and `image/webp` files, and its `source` looks the same:

```python
{"type": "image", "source": {"type": "file", "file_id": map_id}}
```

Later the club uploads an elevation dataset and wants it plotted. Datasets go to the code execution tool through `container_upload`, which has only two fields and drops `source`:

```python
{"type": "container_upload", "file_id": elevation_id}
```